A team that deploys Claude through Microsoft Foundry, Claude Platform on AWS or Amazon Bedrock, bedrock-runtime included, gets a stable way to receive Claude's reasoning in responses. So does a team on Claude Models on Google Cloud, whether Anthropic or Google manages the offering, and a team that calls the Claude API directly. The feature in each case is thinking blocks. Its ZDR (zero data retention) eligibility comes with one caveat: Covered Models are subject to restrictions.